**I made a plugin with Create with Claude and it works great. Where's the button to put it in Anthropic's directory?**

You can't submit it in its current form. A plugin is a package of skills, commands, and connectors, and one that you build with **Create with Claude** in claude.ai or the Claude desktop app is saved to your own account. Anthropic's directory reads plugins from a GitHub repository, so a plugin that exists only on your account gives the directory nothing to read.

Before it can be listed, its files have to be exported and pushed to a public GitHub repository. If your goal is just to hand the plugin to coworkers, Team and Enterprise plans let you share it with specific people or your whole organization from the plugin's page.